Unintended orders can reach the market if an exchange connection contains an error. That risk outweighed the cost of delay for a firm that cannot quote on an exchange before it is connected. In a regulated, competitive market safety and accuracy come first, so correctness ranked above an earlier launch, and a quicker way of building connections was acceptable only at an unchanged standard of quality. This was the position of the trading firm Optiver, as Anthropic's customer case study describes it.